A private equity associate values companies with preferred shares, convertibles and minority interests every month, and she needs the same inputs to give the same answer each time. Kepler, the startup behind Kepler Finance, built for this kind of repeated work. Anthropic's April 30, 2026 article describes recurring, customizable skills for the most common workflows in Kepler's pipeline. One example is enterprise value calculation across complex capital structures like hers. Another is segment revenue waterfall reconciliation across reporting period changes. These skills coordinate between the pipeline's deterministic and nondeterministic stages. They are idempotent by design, which Kepler's profile defines simply: the same input will always generate the same output.